An insurance-claims agent has a helper function that continues interrupted turns. For brevity, the helper rebuilds the tool list from the app's own functions and forgets the tool that consults a second model. First requests succeed, but some continuations come back as a 400.

The missing entry is the Claude API advisor tool (beta `advisor-tool-2026-03-01`), through which the request's model asks another model for advice. While an advisor call is pending, a request that omits the advisor tool from `tools` returns a 400. A call can be pending after `pause_turn`, or with `tool_use` in the same turn, which is exactly when this helper runs.

The fix is to pass the continuation the same `tools` list as the original request, advisor included, along with the beta header. Finished `advisor_tool_result` blocks in the history are not the cause, since they raise no error while the header is sent.